`effort` is a key of the `output_config` dictionary, written `output_config={"effort": "low"}` in the Anthropic Python SDK. For the Claude Message Batches API, it goes inside `MessageCreateParamsNonStreaming`, the type that holds the parameters of one batch request. There it sits beside `model`, `max_tokens` and `messages`. Since every `Request` in a batch has its own `params`, effort is a per-request setting.

```python
request = Request(
    custom_id="review-7",
    params=MessageCreateParamsNonStreaming(
        model="claude-haiku-5-5",
        max_tokens=1024,
        output_config={"effort": "low"},
        messages=[{
            "role": "user",
            "content": "Classify as positive/negative/neutral (one word): It's okay, nothing special."
        }]
    )
)
```